**Turning an async Python function into a tool for Claude**

Suppose Claude should be able to greet a user by name. The function needs a tool name (`"greet"`), a description (`"Greet a user"`) and a schema for its input (`{"name": str}`), and it answers with a `content` list containing an entry of type `"text"`. The Claude Agent SDK for Python attaches those three values, in that order, through the `@tool` decorator.

```python
@tool("greet", "Greet a user", {"name": str})
async def greet_user(args):
    return {"content": [{"type": "text", "text": f"Hello, {args['name']}!"}]}
```